To open a piece of marketing content, a writer can tell a story, make a bold claim, sketch a scenario, ask a question, take a contrarian position or cite a surprising statistic. Each of these six approaches is paired with one example line; the contrarian one is "The best marketing campaigns start with saying no to most channels." The set makes up the hook formulas in the content-creation skill of the marketing plugin, from Anthropic's knowledge-work-plugins GitHub repository.